**Implementation note: finding open calls in a Claude async tools conversation (Python)**

The Claude Messages API doesn't report which async tool calls are running. It reads a call's state only from the conversation, and the application keeps track of running calls itself. Async tools are supported on Claude Opus 4.8 and newer models, for custom tools that the request defines, with no beta header of their own.

A tracker depends on two properties of each `tool_result` block: when it was sent, and whether it ends the call. By timing, the first result is the one in the `user` message right after the call, and each subsequent one is a late result. By effect, a block with `status: "running"` is a running result, and any other block is a final result.

All results of one call share that call's `tool_use_id`: the ID shows up in the running result and again in the final result that holds the outcome. This makes the ID a usable key when `messages` is a list of plain dictionaries:

```python
def running_calls(messages):
    running = set()
    for message in messages:
        if message["role"] != "user" or isinstance(message["content"], str):
            continue
        for block in message["content"]:
            if block["type"] != "tool_result":
                continue
            if block.get("status") == "running":
                running.add(block["tool_use_id"])
            else:
                running.discard(block["tool_use_id"])
    return running
```

A call whose first result is a running result is an async call, and the function lists it until its final result is in `messages`. A progress update, meaning a late result that is itself a running result, adds an ID that is already in the set, so the call stays open. The loop should not end while the set has entries, even when Claude ends its turn.